Whether a payout has been matched, not whether a ledger line exists for it, is the reconciliation question in Xero. Payouts from Square, Stripe and PayPal commonly arrive by bank feed and so already sit in the books as bank lines. The action items for the owner are the unreconciled lines that mention Square, Stripe, PayPal or Shopify Payments in their payee or reference, grouped by processor. Producing that list is the job of Step 3 in Anthropic's month-end-prep skill, from the Small Business plugin.